The policy-diff skill in Anthropic's regulatory-legal plugin has a compressed pre-positioning branch as well as a full gap-closure diff, and a pre-rule notice should trigger the compressed one. The cue is a line in the digest entry: "Pre-rule. Comment deadline [date]. Route to `/regulatory-legal:policy-diff` only as a pre-positioning analysis (no compliance gap yet)." It is added to every Advance Notice of Proposed Rulemaking (ANPR) or Request for Information (RFI) entry by reg-feed-watcher, the feed-checking skill in the claude-for-legal GitHub repository.